Each time Hyun-woo hands work to Claude Cowork, he pastes the same paragraph from a notes file: he is a logistics analyst, he wants a terse tone, and he prefers tables to long prose. Some days he forgets and gets output in the wrong shape.

Global instructions replace that habit. They are standing instructions that apply to every Cowork session, and they suit a preferred tone, an output format, or background about your role. Cowork is available on paid plans. To set them:

1. Go to **Settings > Cowork**.
2. Click "Edit" next to **Global instructions**.
3. Type the instructions in the text box and click "Save."

If his message box no longer shows "Chat" and "Cowork" options, he has the new Claude experience, where these instructions belong to Instructions for Claude in Settings > Your Claude.